Omar keeps a careful editor layout in VS Code, and each time he opens a Claude Code session from the session list it lands in a new editor group and shifts things around. He also relies on plan mode and wants a session he put in that mode to still be in it after he reloads the window.

Claude Code 2.1.335 handles both in the VS Code extension. The new setting `claudeCode.openSessionsInActiveGroup` opens sessions from the session list in the active editor group instead of a new one, so he can use it to keep his layout intact.

For plan mode, the release changed how sessions reopen. A session he put in plan mode comes back in plan mode after a reload, after a restart, or when opened from session history.